How early should a team start preparing for its heaviest traffic, and can AI agents take on part of the work? A site reliability engineer at a ticketing company is drafting a readiness calendar and wants one outside example to show her manager.

The claude.com listing for the December 3, 2026 webinar "Engineers, agents, and Black Friday: what Shopify learned at peak" supplies one. It says that Shopify's engineers spent nine months getting the platform ready for Black Friday. It also says they had help from their own agents, which do two jobs: they review deploys and they suggest load tests. The engineer can cite both the nine-month figure and those two tasks, attributing them to the webinar's listing. The session's speaker is Farhan Thawar, Shopify's VP and Head of Engineering.